Yuki administers Claude Code for a team that connects through a third-party provider. An engineer hit a recurring problem, and Yuki has been stitching together screenshots of the conversation to show their contacts at Anthropic.

The `/feedback` command produces something better suited. On third-party providers, or when no Anthropic credentials are configured, running `/feedback` in Claude Code writes an archive of the transcript, with redactions applied, to the local disk:

```
~/.claude/feedback-bundles/
```

The archive is meant for sending to the Anthropic account team, so the engineer runs the command and Yuki forwards the resulting file. It shouldn't sit for long. Feedback bundles are part of the data Claude Code sweeps automatically, and they are deleted once older than `cleanupPeriodDays`, which is 30 days by default.